Finding out which cell types a single-cell dataset contains starts with attaching the file, such as an `.h5ad`, to a Claude chat with Claude Science added, and asking Claude that question. Along with its answer, Claude sends a plot with one dot per cell, colored and named by type, and tabs along the top recolor the dots by gene, sample or another grouping. This plot is the Claude Science single-cell map, which opens as an interactive viewer on a computer.